Marta runs IT for a logistics firm on Claude Enterprise. She keeps a spreadsheet of the connectors that staff are no longer allowed to ask for in claude.ai, and she suspects it has drifted from reality. The Claude API can give her the authoritative list. The List Connector Request Blocks endpoint, `GET /v1/organizations/connector_request_blocks`, returns the organization's Connector Request Blocks. Each block stops members from asking for one directory connector. Results come most recently set first, so Marta sees the newest decisions at the top. The endpoint belongs to the Connectors API, which is in beta and open to Claude Enterprise organizations only, excluding those with HIPAA readiness enabled. Her requests must carry the header `anthropic-beta: ce-connectors-2026-09-16`.